# Code review: a raw HTTP integration for Claude Opus 5.6

The pull request under review calls the Claude API over HTTP. It pastes a literal key into the `x-api-key` header in a source file and builds this part of the JSON body (`messages` and `tools` are left out here):

```json
{
  "model": "claude-opus-5-6",
  "max_tokens": 4096,
  "temperature": 0.2,
  "thinking": {"type": "disabled"},
  "tool_choice": {"type": "any"}
}
```

**The key.** A key written into code can leak, and a leaked key ends in a 401. Read it from an environment variable such as `ANTHROPIC_API_KEY`.

**`temperature`.** Claude Opus 5.6 rejects the sampling parameters `temperature`, `top_p` and `top_k` with a 400. So do Claude Sonnet 5.6, Claude Opus 5.5, Claude Opus 5, Claude Fable 5/5.1/5.2, Claude Opus 4.8 and Claude Opus 4.7. Delete the line.

**`thinking`.** On Claude Opus 5.6, Claude Sonnet 5.6 and Claude Opus 5.5, either `{"type": "disabled"}` or `budget_tokens` produces a 400 reading `"thinking.type.disabled" is not supported for this model`. Drop `thinking` and set the depth through `output_config.effort`, which defaults to `medium`.

**`tool_choice`.** Types `any` and `tool` return a 400 on Claude Opus 5.6, Claude Opus 5.5, Claude Sonnet 5.6, Claude Sonnet 5.5, Claude Fable 5.2, Claude Fable 5.1, Claude Mythos 5.2 and Claude Mythos 5.1. Send `auto` and name the wanted tool in the prompt, adding `strict: true` to get schema-valid arguments. Structured outputs are the other accepted route.

Suggested revision:

```json
{
  "model": "claude-opus-5-6",
  "max_tokens": 4096,
  "output_config": {"effort": "medium"},
  "tool_choice": {"type": "auto"}
}
```